Priyanka runs internal tooling at a logistics company. Whenever a new regional office opens, she emails an owner and asks for the office's name to be added to the choices that people pick from when labeling their Claude projects. She wants her onboarding script to do this.

The Add Project Tag Value endpoint of the Claude Admin API covers it. A project tag key has a list of values, and this call adds one value to that list:

```
POST /v1/organizations/apps/project_tag_keys/{project_tag_key_id}/values
```

Priyanka's script replaces `project_tag_key_id` with the ID of the tag key, which starts with the prefix `tkey_`, and sends the office name as `value` in the body. The Admin API for project tags is in beta for eligible Claude Enterprise organizations, so the request also carries the header `anthropic-beta: ce-project-tags-2026-10-09`.